**I searched the Claude Code extension's settings in VS Code for a font option and came up empty. Is the chat panel's font adjustable at all?**

It is, but through VS Code's chat font settings. Search VS Code's settings for `chat font` to find them. Their names begin with `chat.`, such as `chat.fontSize` and `chat.fontFamily` (both need VS Code 1.104 or later), instead of the `claudeCode.` prefix that the Claude Code VS Code extension's own settings carry.

One side effect is worth knowing before you change anything: these chat font settings also style VS Code's built-in chat. A new size or typeface that you choose for the Claude Code chat panel will apply to the built-in chat as well.